Halfway through preparing a release, Priya gets a message from her product manager asking where things stand. Her progress lives in a Claude Code session, and the manager wants something he can open and look through himself.

On June 18, 2026, Anthropic announced that Claude Code supports artifacts. An artifact captures a session's work in progress as a live, interactive web page that can be shared with a team, and it updates itself as the session works. Priya could ask for a release checklist, which fills itself out as work gets done, and share it with her manager. Anthropic's other examples are pull request (PR) walkthroughs, system explainers and dashboards that a viewer can filter and sort. The same feature applies to sessions as different as investigating an incident, refactoring a service or analyzing months of data.